**Q: groupId, artifactId, version for the Claude API client in Maven? Filling in a dependency entry.**

For the Anthropic Java SDK, the `groupId` is `com.anthropic`, the `artifactId` is `anthropic-java` and the `version` is `3.24.0`. Written out as a Maven `<dependency>` element:

```xml
<dependency>
    <groupId>com.anthropic</groupId>
    <artifactId>anthropic-java</artifactId>
    <version>3.24.0</version>
</dependency>
```

Note that neither the group nor the artifact contains the word "Claude"; both use the Anthropic name. If the project later targets a cloud platform, this entry remains in place and the platform's own artifact, for example `anthropic-java-aws` for Claude Platform on AWS, is added next to it with the same version number.